# Worked example: moving a research agent to self-hosted Claude Managed Agents

A team runs a research agent on hosted Claude Managed Agents and wants to run it on its own server.

**Getting access.** The team asks its Anthropic account team for access to self-hosted Claude Managed Agents, which is how access is requested.

**Enabling the web.** The agent relies on `web_search` and `web_fetch`. The operator confirms that the inference provider supports both, adds the following to the YAML settings file, and applies the change:

```yaml
web_tools:
  enabled: true
```

**Supplying URLs.** The agent's system prompt names a release notes URL, and a second URL arrives in the result of an MCP tool. Neither location makes a URL fetchable, and a file would not either. The eligible origins are a user message, a custom tool result, a search result and a fetched page. The team places both URLs in the user message that starts the task. Links on those pages can then be fetched too, because they come from a fetched page.

**Accounting for usage.** In one run the agent fetches the two starting pages and three linked pages. Those five fetches add five model requests, which the inference provider bills. Some pages are long, so the operator also sets `web_tools.max_content_tokens` to bound the number of tokens that the model reads from each one.

**Knowing the alternative.** This agent researches public release notes, so the built-in tools fit. Had the team needed to keep queries and URLs under its own control, it would have provided web access through its own MCP server instead.